Mr Tan owns a small logistics firm and is deciding whether to let his staff link an AI assistant to the company accounts. His list of fears is short: a wrong entry going straight into the books, an old invoice being altered, a record vanishing, or a message reaching a customer without his knowledge.

His accounts are in Taokeh, accounting software for Malaysian small businesses, and the link in question is the Taokeh connector for Claude. The connector has no tool that posts to the ledger, changes a posted document, deletes anything or sends an email, which covers all four items on his list.

What the connector does offer is reading and drafting. Claude can answer questions from the live books and file pending drafts. A draft is posted only when someone in Mr Tan's company checks it against the original and approves it in Taokeh.